**The tool error as the report for late failures**

The tool error is the form in which an MCP server reports anything that goes wrong once a tool is already running for a self-hosted Claude Managed Agents deployment. From that point on it takes the place of the `401` answer (missing or invalid token) and the `403` answer (missing scope), whatever the failure is. The reason is duplication: if the server answers differently after the tool has begun, the deployment can send the request again, and the same tool executes a second time.